Is any current Claude model priced above the legacy Claude Opus 4.6? One is, by $3 per million input tokens and $15 per million output tokens, for base rates of $8 / $40 against $5 / $25. It matches Claude Opus 4.6 in defaulting to `high` effort on the Claude API, and its knowledge is most reliable through June 2026. This highest-priced member of the current lineup is Claude Fable 5.2.